On Claude Platform, "orchestration mode" describes a pattern that a developer builds, and the Claude API has no parameter that enables it. The pattern makes fan-out to parallel subagents the default for a session, and it has three parts. Requests run at a documented effort value, `xhigh` in Anthropic's example. Mid-conversation system messages announce that the mode is active, on models and platforms that support such messages. The orchestration tool's description grants standing consent, so the model may start multiagent workflows without asking first.